**Q: I was about to write a recursive helper that walks through pages of message batches. Does Anthropic's TypeScript SDK already handle that?**

It does, so you can skip the helper. List methods in the Claude API are paginated, and the SDK lets you iterate over the items of all pages with `for await ... of`. Put the list call directly in the loop, without awaiting it first:

```typescript
const all = [];
for await (const messageBatch of client.messages.batches.list({ limit: 20 })) {
  all.push(messageBatch);
}
```

Each iteration gives you one message batch, not a page. The SDK requests more pages on its own as the loop needs them, and `all` ends up holding every batch. Awaiting `client.messages.batches.list()` by itself returns a single page instead.